The cloud metadata server should be out of reach for every tool call in a self-hosted Claude Managed Agents (beta) sandbox, and so should the cloud credentials of the worker. On a cloud platform the worker authenticates with that platform's credentials in place of the environment service key, so those are the credentials to keep away from tools. No platform is exempt: the rule holds on each cloud platform through which Managed Agents is used.